**Q: When I click through from Claude's crisis banner, the counselor gets my chat so they know the background, right? I figured Anthropic forwards it.**

No, nothing is forwarded. Anthropic does not send your Claude conversations to crisis helplines or to the safety plan tool, and your interactions with Claude remain with Anthropic. Helpline personnel have no access to your messages, your account information, or anything else related to your use of Claude. The same is true of the digital safety plan, which is run by Koko, a nonprofit separate from Anthropic.

In practice, the responder won't know what you discussed with Claude unless you tell them yourself. How much of that background you share is up to you.